**Why two Claude Code users can run out differently**

One developer sees Claude Code pause with a "limit reached" message, while a colleague on another setup never hits a stop and simply gets charged for each token. The explanation is how each of them signed in. The first is using a Claude Enterprise seat and the second an API key. That choice determines the metering of usage, and everything else about Claude Code's behavior is identical for both of them.